The setup flow for Claude Models on Google Cloud (Anthropic managed), Anthropic's Claude API reached through a Google Cloud project, runs in this order:

1. Subscribe in Google Cloud Marketplace.
2. Enable the services on the project.
3. Set up your Anthropic organization.
4. Open the Claude Console.

The first project goes through all four. For each additional project, repeat the steps inside that project, beginning at step 2.